"Claude with Amazon Bedrock" is a Claude Academy course whose learning outcomes include configuring and optimizing Claude's advanced features. Three such features are named: extended thinking, vision capabilities, and prompt caching. The course teaches them as part of its 8 hours on integrating and deploying Claude through Amazon Bedrock.